Checkout at a meal-kit shop includes a step where Claude suggests substitutions for sold-out ingredients. The Go developer who owns checkout sees the Claude work recorded separately from the order it served, so a slow checkout can't be read as one story.

With OpenTelemetry tracing, the way to connect Claude API spans to an application's traces is to call the Anthropic SDK from inside one of the application's own spans. A span is a timed record of one operation, and spans nest. The result has three levels: the application's span contains the SDK span, and the SDK span contains the API span.

```go
ctx, span := otel.Tracer("checkout").Start(ctx, "suggest_substitutions")
defer span.End()
message, err := client.Messages.New(ctx, params)
```

In Go this also requires `otel.SetTextMapPropagator(propagation.TraceContext{})` at startup. Otherwise the SDK sends no `traceparent` header and API spans cannot join the trace.